When Dr. Okafor had two services connected to Claude, her long literature-review chats never felt cramped. After she added many more, she began wondering whether idle connections were costing her room for the papers she pastes in.

They can. Every connector, meaning a service connected to Claude, takes up space in a conversation. A handful is rarely noticeable. As the library grows, the combined overhead can cut into what is left for the actual work: documents, code, and conversation history.

Claude's **Tool access** setting addresses this by controlling when and how connectors load. For a chat that is running into length issues, Dr. Okafor can type "/" to open the menu, mouse over "Connectors," then "Tool access," and select On demand, which loads only the connectors Claude finds most relevant to her request.